**Q: Does anything nudge Claude to save notes during a task, or only once it's finished? I've never used the memory tool before.**

The nudge is to save along the way. When the memory tool (`{"type": "memory_20250818", "name": "memory"}`) is in your request's `tools`, the Claude API automatically adds text to the system prompt. That text tells Claude to record status, progress and thoughts in memory as it makes progress. It closes with the reason for doing so:

```text
ASSUME INTERRUPTION: Your context window might be reset at any moment, so you risk losing any progress that is not recorded in your memory directory.
```

You don't send any of this yourself. The memory directory is `/memories`, and your application carries out each write that Claude requests there.